When a user watches Claude Fable 5.2 call tool after tool with nothing to read, the agent harness can detect the silence and react. A step is silent if it has no `text` block and no `thinking` block holding text. Because `thinking.display: "omitted"` leaves every `thinking` block blank, detection has to run under `"summarized"` or the beta `"updates"` value, which needs the `thinking-display-updates-2026-08-18` header. The technique is to count consecutive silent tool-calling steps and add a reminder to update the user after several have gone by.